The director of a travel agency is fine with Claude sending email for agents as long as it checks first, but wants file editing switched off entirely. An older internal note mentions "Needs approval", which she can't find.

In the Microsoft 365 connector on Team and Enterprise plans, that setting is now named **Always ask**. With it, Claude asks at least the first time it uses the tool in a conversation, and members can't choose **Always allow** for it. That suits the email tools.

For file editing she picks **Blocked**, which means Claude can't use the tool through this connector for any member. As an Owner, she sets both in each tool's row under **Organization settings > Connectors**, in the **Microsoft 365** row's **See details**.